Newly written standards for creative work need a check: can they really separate adequate work from excellent work? A creator finds out by taking one of their own older pieces and testing the standards against it. In Claude Academy's "AI Fluency for Creative Work" course, this test closes the Practice Articulation Workbook exercise, after the practice has been described and the standards drafted. The course calls the step calibrating.